Claude Managed Agents, the feature that runs an agent's tools and code in a cloud environment or a self-hosted sandbox, uses this beta header value:

```
managed-agents-2026-04-01
```

Its status is beta on every platform that supports it. Those platforms are the Claude API, Amazon Bedrock, Claude Platform on AWS, and Claude Models on Google Cloud (Anthropic managed).